**Q: Once crm-autopilot has logged an email to a deal, what do I actually see back?**

The happy-path example in the crm-autopilot skill of Anthropic's small-business plugin ends with a report step. With its made-up sample data, the report reads:

> Logged email activity to Acme Q2 Expansion:
> *"Sarah confirmed 50 seats at USD 360/seat (USD 18K). Signed SOW coming Friday."*
> Timestamped yesterday 4:12pm. No contact created — Sarah was already on the deal.
> [HubSpot: Acme Q2 Expansion]

That message names the deal that received the email activity and quotes the summary that was logged. It also gives the timestamp, says that no contact was created, and closes with a reference to the deal in HubSpot.